Someone building a Model Context Protocol (MCP) server that offers Agent Skills (directories of workflow instructions for an agent) may want a server-side example to examine. The Skills Extension proposal, SEP-2640, created 2026-04-23, points to one such example and labels it a prototype. It is pull request #3046 in the `github/github-mcp-server` repository, which belongs to the GitHub MCP Server.